**Q: Once I end a call with an error result, that tool is done for the session, right? And does the error take down the agent's other work?**

Neither is true. In a Claude Managed Agents (beta) session with async tools, a `user.custom_tool_result` event with `is_error` set to `true` ends one call. The script that made the call gets the error, and the agent's other scripts continue. The agent might also call the same tool again after you end the call. Build for that by making a repeated call safe. A custom tool that sends a notification, for instance, should be able to take the same request twice without doing harm.